Measuring the length of a streamed summary means reading a different field from the one used for reply text. When threshold compaction (beta header `compact-2026-01-12`) condenses older context in the Claude Messages API, ordinary text still arrives in `text_delta` events under `delta.text`. The summary instead sits under `delta.content`, and the delta type that carries it is `compaction_delta`. A Python SDK helper can handle both cases:

```python
def describe(delta):
    if delta.type == "text_delta":
        return delta.text
    if delta.type == "compaction_delta":
        return f"[summary: {len(delta.content or '')} chars]"
```